**Recording deprecated approaches in an Agent Skill**

Sometimes an Agent Skill on Claude Platform needs to mention a legacy way of working while keeping its main instructions uncluttered. The solution is to separate the two. What applies today is described under the heading "Current method." Legacy material is set apart, for example wrapped in a details block like this one:

```markdown
<details>
<summary>Legacy v1 API (deprecated 2025-08)</summary>
...
</details>
```

That block sits under a heading named "Old patterns," which supplies the historical context.